**Can a Claude Code mod make the background react to my mouse?**

*I got a static backdrop working in the Desktop app. Is there any way to make it move, or glow wherever my cursor is?*

Yes, in the Desktop app's Code tab. Wrap one `Svg` child in a `Shader` element when your mod draws its backdrop. The `Shader` element points at a shader file, which is code that works out the color of every pixel on the GPU, and the app paints that output on top of your `Svg`. This is how a backdrop animates and tracks the user's pointer.

`Shader` needs Claude Code v2.1.326 or later in the Code tab, so check the version running there before you write anything. The terminal doesn't draw backdrops.